Records restored from a backup of self-hosted Claude Managed Agents are out of date, and they should be fixed before sandboxes run again. For that reason, the restore procedure has you launch only the old release's server, with no sandboxes, and make the corrections against it. On Kubernetes that means deploying the server chart alone, and on Docker Compose it means starting just the `cma-server` service. Check the old release's version first: anything before 0.16.0 names its services and commands differently, and those earlier names apply for the rest of the restore.